A reviewer sends a note about the test set for a coding-help bot built on the Claude API: "some labels may be stale." The maintainer has hundreds of cases and no idea where to begin, so the note sits unanswered.

An actionable finding in an eval audit is specific and cites evidence. The evidence can be a file, a function, a case ID or a transcript line. A label here is the expected answer stored for a case, and the reviewer's note points to none of them.

Compare this version: "Case 14's expected answer looks stale - the library changed its default in v3." It names the case and gives the reason, so the maintainer can open one row, check the claim and correct the answer. The reviewer goes back through the remaining notes and attaches a location of that kind to each one.